"{YourAgentName} Powered by Claude" is a naming pattern that the branding guidelines for Claude Managed Agents (beta) allow. It is meant for partners that have an existing agent name. The placeholder {YourAgentName} is replaced with that name, so an agent already called Atlas would appear as "Atlas Powered by Claude". Using Claude branding in this way is optional.